**Create first or register first? Confused about the order for EFS on S3.**

Registering first is allowed. For customer-owned storage in Enterprise Frontier Safeguards (EFS, in beta), the Admin API accepts an Amazon S3 bucket that hasn't been created yet. Registration produces an External Storage, which is Anthropic's record of the bucket and not the bucket itself, so you are only stating which bucket you intend to use.

Those details then do some work for you: the Claude Console uses them to fill in your setup file. You still fetch that file from the Claude Console, even when the rest of your setup is scripted. Choose the AWS account ID, bucket name and region before you register, because the request includes all three.